A crossword publisher uses Claude to check clues and wants Anthropic to notify its server about organization-level problems. Its first test uses the Python SDK with an Admin API key, and still fails with `404`:

```python
client = anthropic.Anthropic()
endpoints = client.beta.organization.webhooks.list()
```

Nothing in this call needs changing, because the SDK sends the `webhooks-2026-10-07` beta header itself. Organization webhooks (beta, Claude API) also answer `404` for two reasons that concern the organization: Anthropic hasn't turned the feature on for it, or it has HIPAA readiness enabled.

The first matching case decides. With HIPAA readiness enabled, organization webhooks are unavailable. Otherwise, an organization that can use customer-managed encryption keys already has them. Any other organization, including one with only customer-owned storage, requests access from its Anthropic account team.